**The first memo Claude Cowork drafted was decent, but it didn't sound like us, and I wasn't sure where to start checking. Any tips?**

There is a fix for each complaint. For the style, drop a memo you like into the working folder, which is the folder Claude reads from and writes the memo back to. Claude then matches that example's structure, citation style and voice. For the review, add "flag anything you're not confident about" to your legal research prompt. The flags show you where to look first when you go through the draft.